**Two ways to reach an authentication system with Claude Code**

Authentication recurs in the appendix of Anthropic's guide "Scaling agentic coding across your organization". Two of its examples build login and password reset features, and they tell Claude Code what is wanted in different ways.

The first example is test-driven, meaning that tests define the target before the code exists. Once Claude Code has generated the Python `AuthSystem` class, the developer enters Step 4, the "green phase", by rerunning `pytest tests/test_auth_system.py -v` with the expectation that every test passes. The sample implementation is still not complete at that point. In `auth_system.py`, the method `_send_reset_email` has only `pass` as its body, and a comment says that actual email sending is to be implemented in production. Improvements arrive afterward in Step 5, where Claude Code is asked to review the system for security improvements, add rate limiting for login attempts and enhance error handling, all while staying compatible with the existing tests.

The second example, the "well-structured prompt example" for a user management REST API, describes the interface in the prompt itself. Each endpoint appears with its HTTP method, path and purpose. The `/api/auth` group holds register, login, logout, refresh, forgot-password and reset-password, all as `POST` routes. Under `/api/users`, a user can get, update or delete the profile and change the password. The `/api/admin/users` group is for admins only and lets them list users, get a specific user, update a user's status or delete a user.